**An unfamiliar package appears after upgrading to Anthropic Python SDK v1**

Reviewing a pull request that upgrades the Anthropic Python SDK from `0.x` to v1, Lena notices a dependency she has never seen: `httpx2`. She asks whether it is a mistake and whether the team must learn a new networking library.

It is intended. In v1 the SDK's HTTP layer moved off `httpx`, which is no longer actively maintained, and onto `httpx2`, an API-compatible fork that the Pydantic team maintains. It is a drop-in continuation of `httpx`: the classes are the same, the behaviour is the same, and security fixes are included.

Her team's own code is affected only where it hands `httpx` objects to the SDK or inspects those it gets back. Tracing and HTTP mocking tools that patch `httpx` also need attention, because they silently stop seeing the SDK's requests until pointed at `httpx2`.